**A conversation at a company that builds a platform on Claude**

Mara and Idris work on a product that serves Claude to its own end users through the Claude API. Idris has been reading about Access Transparency, which writes an `anthropic_access` event to the Compliance API Activity Feed each time an Anthropic employee views covered content.

**Idris:** Do we already have it?

**Mara:** Our Anthropic account representative can tell us. The representative is also the person an organization contacts to request it.

**Idris:** Then I'll send a request today.

**Mara:** Our case is different. Platform deployments like ours can't get it on request. Attaching a customer-managed key can turn it on, and we should talk through our use case with the representative. Platforms that offer Enterprise Frontier Safeguards to their customers follow separate guidance on when and where it turns on.

**Idris:** So it's part of CMEK, customer-managed encryption keys?

**Mara:** No, Access Transparency doesn't require CMEK in general. The two do interact. With CMEK, when Anthropic preserves content outside our key for safety, a distinct `cmek_preserve` event lands on the same feed.

**Idris:** If it gets enabled, will we see views of last month's traffic?

**Mara:** Perhaps some, but we couldn't rely on it. Coverage applies to content written to the Claude API on or after the enrollment date. Events for older content might appear, and retroactive coverage isn't guaranteed.

**Idris:** And would Anthropic's reviewers be able to see less once it's on?

**Mara:** Neither less nor more. It only records access. Our agreement with Anthropic and the Usage Policies govern why personnel may look at content, and enabling the feature leaves those purposes unchanged.